**When can my UI hide the "agent is working" spinner?**

*Currently I hide it as soon as `while let Some(event) = stream.try_next().await?` exits. Rust backend, Claude Managed Agents beta.*

Leaving that loop doesn't tell you enough. The session's SSE (server-sent events) stream can end, or `try_next()` can fail, before the turn is over. Base the decision on status events instead: an idle event whose stop reason isn't `requires_action`, or a terminated event.

```rust
Event::SessionStatusIdle(idle) => {
    if idle.stop_reason.kind() != "requires_action" {
        break;
    }
}
Event::SessionStatusTerminated(_) => break,
```

Here `Event` is an alias for `BetaManagedAgentsStreamSessionEvents`. If the stream stops without one of those events, keep the spinner, reopen the stream, read the history with `events.list(&session.id).auto_pager()` and skip event IDs you've handled.